The head of training at a law firm worries that adopting an AI document tool will mean weeks of teaching attorneys how to phrase instructions for a model. With Hebbia, a platform powered by Claude, that skill is handled by a built-in prompt generator. Hebbia says in Anthropic's case study that the generator was "largely inspired by the Anthropic prompt generator." It is an example of Hebbia's meta-prompting, the practice of creating prompts that generate other prompts, which lets Hebbia automatically produce optimal prompts for different types of analysis tasks. The case study says this approach eliminates the need for users to master prompt engineering themselves. Attorneys would interact with Hebbia in natural language and would not need to write technical prompts.